`ToolUnion` is the union type behind `MessageCreateParams.Tools` in the Claude C# SDK, but it is not the type that token counting uses. `MessageCountTokensParams`, the parameter object for `client.Messages.CountTokens`, has its own `Tools` property built on `MessageCountTokensTool`. The distinction is relevant only to code that passes tools, and the compiler reports it wherever it matters.